**A candidate turned down our offer after I'd invited him. How do I get the seat back?**

*He never clicked the link to join our Claude Enterprise organization, and I'd like to give his spot to someone else.*

It depends on your plan. If it has a finite seat pool (a fixed number of seats to hand out), his invite is in the `pending` state and is holding one of them. There are two ways to release it: withdraw the invite, or leave it until it expires. Withdrawing avoids the wait. With the Admin API, list invites (`read:members` scope), find his, and withdraw it (`write:members` scope).

If your plan has no seat pool, there is nothing to recover, because invites consume nothing on those plans.